**The path to `conversation_id` in an Anthropic Ruby SDK request**

`conversation_id` is the OpenTelemetry conversation identifier for a call, and the Anthropic Ruby SDK takes it on the request itself. It is reached through two enclosing keys: `request_options:` on the method call, then `open_telemetry:` within that hash. In this Messages API call to `claude-opus-5-6`, the value is the string `"conv_42"`.

```ruby
message = client.messages.create(
  model: "claude-opus-5-6",
  max_tokens: 1024,
  messages: [{role: "user", content: "Hello, Claude"}],
  request_options: {open_telemetry: {conversation_id: "conv_42"}}
)
```